**Why a local URL from a bootstrap server has no effect in Claude Desktop**

An administrator might return `"inferenceGatewayBaseUrl": "https://127.0.0.1"` from a bootstrap server, the endpoint that delivers per-user configuration, and find that Claude Desktop doesn't use it. Changing the scheme won't help, and neither will switching to `localhost` or `[::1]`. All three are loopback hosts, and the app ignores loopback hosts in every URL-valued key of a bootstrap response.